A public-transit trip planner keeps its key expiry dates in one engineer's calendar, and half the keys are called "test" or "new".

In a Claude Console organization, the Admin API supports a better routine: monitor key usage, audit each key's `expires_at`, and rotate keys periodically. The field is `null` for a key that has no expiration. This Python script lists the dates, and leaving out `workspace_id` includes organization-scoped keys:

```python
import anthropic

client = anthropic.Anthropic()

api_keys = client.organization.api_keys.list(limit=10, status="active")

for api_key in api_keys:
    print(f"{api_key.id}: {api_key.name} ({api_key.expires_at})")
```

Here `limit` sets the page size, not the total. Workspaces and API keys should have meaningful names and descriptions, and `client.organization.api_keys.update` renames or deactivates a key. For rotation, the replacement key is made in the Claude Console, since the Admin API can't create API keys.